To steer a pretrained language model toward one writing style, one task or one subject area, a team can continue its training on extra data chosen for that goal. The model then starts reflecting and copying the traits of that dataset. Before going ahead, the team has to weigh the data itself and how it might affect the model's biases and performance. This method is fine-tuning. It is not available through the Claude API at present, and interested developers can ask their Anthropic contact about it.